Two entity names that differ only by a comma probably refer to the same company, so such near-matches are put to the user for confirmation when a registered agent's report is matched by name against the compliance tracker. The closing summary counts entities updated and matched, lists those found in the report but missing from the tracker (they may need adding to the entity table), and lists tracker entities the report omits, whose status stays unchanged. This is how `--update --from-report` works in the entity-compliance skill of the corporate-legal plugin in `anthropics/claude-for-legal`.